**Aliases for `clear` in Claude Code's `/goal` command**

The `clear` argument of `/goal`, which removes the session's active completion condition, has five accepted aliases in Claude Code: `stop`, `off`, `reset`, `none`, and `cancel`. Typing `/goal stop` or `/goal cancel` therefore has the same effect as `/goal clear`. The separate `/clear` command, whose job is to start a new conversation, removes any active goal too.